**`attachVideo()` in the Zoom Video SDK for Web**

`attachVideo()` is the method to use for displaying video in the Zoom Video SDK for Web, according to the video-sdk/web skill of the partner-built Zoom plugin in anthropics/knowledge-work-plugins. The skill's quick start puts the instruction this way: "Use attachVideo(), NOT renderVideo()". Its `attachVideo()` patterns are collected in the file `examples/video-rendering.md`.